Package managers on, MCP servers off: Go code can express that combination for a Claude Managed Agents cloud environment with limited networking, because each has a separate setting. Both values are written with the Anthropic Go SDK helper `anthropic.Bool(...)` instead of a bare `true` or `false`. The two fields, found on `anthropic.BetaLimitedNetworkParams`, are `AllowPackageManagers` and `AllowMCPServers`.

```go
limited := &anthropic.BetaLimitedNetworkParams{
    AllowPackageManagers: anthropic.Bool(true),
    AllowMCPServers:      anthropic.Bool(false),
}
```